**Q: For plate data in Allotrope format, I believe measurements should be split up by well rather than collected in one document. Does the instrument-data-to-allotrope skill agree?**

It does. The instrument-data-to-allotrope skill in Anthropic's bio-research plugin (knowledge-work-plugins repository) lists putting all measurements in one document as a common mistake when producing Allotrope Simple Model (ASM) output. Its correction is to group measurements by well or sample location.

The same list contains a related mistake, which is missing procedure metadata. To avoid it, the skill says to extract all device settings for each measurement, and it stresses the word "ALL" in that instruction.